**Comparison: receiving video frames in WinForms and in WPF with the Zoom Video SDK**

The UI Integration Guide for Zoom Video SDK Windows belongs to the partner-built Zoom plugin in Anthropic's knowledge-work-plugins GitHub repository. Both of its C# options, WinForms and WPF, reach the native SDK through a C++/CLI wrapper, a layer that connects managed .NET code to native C++.

The two frameworks share a starting point, the guide's Pattern 7 on thread marshaling. Native callbacks occur on background threads. The handler's `onVideoFrame` builds a managed Bitmap from the YUV frame on that native thread and fires an event through `FireVideoFrameEvent`. Getting the result onto the UI thread is the C# consumer's job.

WinForms asks whether marshaling is needed:

```csharp
wrapper.VideoFrameReceived += (sender, e) => {
    if (InvokeRequired) {
        BeginInvoke(new Action(() => pictureBox.Image = e.Frame));
    } else {
        pictureBox.Image = e.Frame;
    }
};
```

WPF tests for access and negates the result:

```csharp
wrapper.VideoFrameReceived += (sender, e) => {
    if (!Dispatcher.CheckAccess()) {
        Dispatcher.BeginInvoke(new Action(() => image.Source = e.Frame));
    } else {
        image.Source = e.Frame;
    }
};
```

| Aspect | WinForms | WPF |
|---|---|---|
| Thread check | `InvokeRequired` | `Dispatcher.CheckAccess()` |
| Marshals when the check is | true | false |
| Marshaling call | `BeginInvoke` | `Dispatcher.BeginInvoke` |
| Property that receives the frame | `pictureBox.Image` | `image.Source` |
| Minor issues found in review | 3 | 4 |

The last row comes from the guide's production quality review. It rated both samples Good and production ready with fixes, the same verdict that it gave the Win32 sample and the C++/CLI Wrapper, each of which had 4 minor issues.